**Questions and answers: how Claude Tag and people divide data work at Anthropic**

The answers below reflect what Anthropic's data team reported on August 13, 2026, about its Slack data analytics agent, which is built on Claude Tag.

*Who checked Claude's fixes in the cases the team described?*
A person did in both dashboard cases. When a revenue dashboard slowed, Claude traced it to uncached query results plus a bug delaying how results reached the page. The owner asked about other dashboards, and dozens proved to have the same caching error. Claude wrote that fix and a data team member reviewed it, with every impacted dashboard at full capacity in less than an hour.

*And the second case?*
Someone asked in a public channel whether a dashboard covered a new usage category. Within 90 seconds Claude had explained the data definition, confirmed the segment was absent, proposed a fix, and drafted a PR. Claude merged it and refreshed the dashboard after a data scientist's review and approval.

*What happens when a pipeline fails?*
An observability loop, one of the recurring jobs the team set up, has Claude start investigating, draft a fix, and ping the on-call person. For an unexpected KPI move, Claude proposes likely explanations, a holiday effect or an upstream data change for instance, and checks them.

*Who decides whether a question needs a human?*
In the triage loop on the data questions channel, Claude makes that call for each new question, choosing among a direct answer, a deeper investigation, and bringing in a person.

*Does Claude watch experiments?*
Yes. During a launch or experiment it gives readouts multiple times a day. In one experiment it spotted a settings change partway through, and the team caught and fixed the issue early.